To tell every Claude surface and Anthropic's directory what a plugin is called, which version it is, what it does, who wrote it, and how it is licensed, a developer fills in the plugin's manifest. The identifier goes in `name`, the display form in `displayName`, and the rest in `version`, `description`, `author` (an object holding `name` and `url`), and `license`. These fields live in `.claude-plugin/plugin.json`:

```json
{
  "name": "expense-reports",
  "displayName": "Expense Reports",
  "version": "1.0.0",
  "description": "File, track, and approve expense reports from a conversation.",
  "author": { "name": "Example Corp", "url": "https://example.com" },
  "license": "MIT"
}
```